Open an existing tunnel's page in claude.ai and run three checks. Is there a **Beta** badge? Does **Beta token** appear? Is the **Connect tokens** section absent? A yes to any question means that this tunnel to private Model Context Protocol (MCP) servers is a research preview tunnel, and the Claude Enterprise organization should look at the upgrade from research preview before going further.